So that no supplier is accused on half the picture, a finding that blames purchased material in Claude for Manufacturing must travel with the evidence that contradicts it and with the other candidate causes competing against it. Confidence in the determination does not waive this requirement. The two required fields are named `evidence_against` and `competing_candidates`, and they belong to the supplier-caused flag contract followed by the plugin's `root-cause-capa` skill, which Anthropic publishes in the anthropics/claude-plugins-official repository.